# Memory Versions and Redaction on Amazon Bedrock

The Claude API on Amazon Bedrock offers memory stores in beta. A memory store holds memories, and each memory has a history. That history grows by one entry, called a memory version, every time the memory changes. The route of the change makes no difference: a change made through the API adds one version, and so does a change made through a memory tool.

The API represents each entry as a `BetaManagedAgentsBedrockMemoryVersion` object. One such object records a single change to a memory on Amazon Bedrock, together with who made it.

Redaction operates on one version at a time. The beta endpoint for it is named Redact a Memory Version:

```
POST /anthropic/v1/memory_stores/{memory_store_id}/memory_versions/{memory_version_id}/redact
```

Its return value is a `BetaManagedAgentsBedrockMemoryVersion` object, the same type that describes any entry in the history.

A redacted version can still be retrieved. The retrieval succeeds, but four fields come back as `null`:

- `content`
- `path`
- `content_size_bytes`
- `content_sha256`

An application that walks through a memory's history therefore has to tolerate versions whose content, path, size and hash are all absent. It cannot wait for a failed request to reveal a redaction, because no failure occurs. The field that answers the question directly is `redacted_at`, and it is the one to check when code needs to know whether a given version was redacted.

Consider a memory that was changed twice through the API and once through a memory tool. Those three changes added three versions. If the second one is redacted, retrieving it still works, its four content-related fields are `null`, and its `redacted_at` field reveals the redaction.